A marketing analytics team is tidying its Terraform files and marks two blocks for removal: a report-formatting skill used with Claude Managed Agents and the workspace of a finished campaign. One engineer assumes that older revisions of the skill will survive and that the workspace can be restored later.

Both assumptions are wrong for the beta Anthropic Terraform provider. Destroying an `anthropic_skill` deletes every version of the skill, not only the latest. Destroying an `anthropic_workspace` archives the workspace permanently, and its API keys stop working, which would cut off any dashboard job still using one.

The team therefore reviews the plan before applying the removal, and checks whether anything still depends on the skill or on those keys. What destruction does to other resource types is described on the deletion protection page of the Terraform provider docs and on the Terraform Registry.